**Keeping a background session quick to respond**

A Claude Code background session can be slow to respond right after you attach to it. The supervisor (the process that runs background sessions) has to restart the session's process, and the right response is to wait while the `Session is starting` note is showing. For a session you want to keep responsive, agent view offers pinning. In this research preview interface, where shortcuts may still change, the key that pins a session is `Ctrl+T`.